**Does a 503 from auth.claude.com mean my refresh token is still good?**

*I'd been treating any 503 as "nothing happened, try later" when refreshing Claude Linked billing tokens.*

That holds only for a 503 with two marks: `"type": "error"` at the top level of the JSON body and a `retry-after` header. That combination is a refusal, and it keeps the refresh token valid. Anthropic's Python sample for Linked billing (Claude Platform OAuth, in beta) tests for it this way:

```python
refused = (
    response.status_code == 503
    and error_body(response).get("type") == "error"
    and "retry-after" in response.headers
)
```

`error_body()` returns the parsed JSON object, or an empty dict if there isn't one. Every other `5xx`, including a 503 missing either mark, is handled as a lost refresh that might have taken effect and replaced your token.